# Exercises: predicting `valid` in a Plugins API marketplace report

Claude Enterprise administrators can ask the Plugins API what a synchronization of marketplace content would do, using `validate_repository` (a public GitHub repository) or `validate_archive` (an uploaded `.zip`). The report's `valid` field is `true` under two conditions: `marketplace.json`, which declares the plugins, is well-formed, and `plugin_errors` has no entries. Predict each outcome before reading the answer.

**Exercise 1.** `marketplace.json` is well-formed, and the only finding is this:

```json
"plugin_warnings": [
  {
    "name": "release-notes",
    "warnings": [
      {
        "message": "plugin.json has unrecognized top-level keys: owners",
        "error_code": "marketplace_sync_plugin_unrecognized_keys"
      }
    ]
  }
]
```

*Answer:* `valid` is `true`. Warnings, grouped as one `{name, warnings: [{message, error_code}]}` entry per plugin, never make it `false`.

**Exercise 2.** The report also lists `deploy-helper` in `plugin_errors` with `marketplace_sync_bin_directory_not_allowed`.

*Answer:* `valid` is `false`. Every `{name, error, error_code}` entry in `plugin_errors` names a plugin that synchronization would skip.

**Exercise 3.** One plugin's source is hosted on GitLab, and everything else is clean.

*Answer:* Validation fetches no plugin source outside GitHub. The plugin normally receives the warning `marketplace_validate_source_not_checked`, which leaves `valid` as `true`, yet that source remains unexamined until the marketplace really synchronizes.

**Exercise 4.** An uploaded archive declares a plugin whose source is a separate, private GitHub repository. Does uploading the archive let validation read it?

*Answer:* No. Both endpoints read GitHub plugin sources outside the repository anonymously, just as `validate_repository` reads the repository itself. The private source is reported as not found, and validation can also report `marketplace_repo_sign_in_required`, meaning that a GitHub sign-in is needed.